A nonprofit's communications lead has finished an annual report layout. The board wants a file to print, the director wants slides, and a volunteer wants to keep working on it in the app she already knows.

Claude Design covers these requests in two ways. The first is export: it produces PDF, PowerPoint, or HTML. The board can get the PDF and the director can get the PowerPoint file.

The second is connectors, which send work from Claude Design to other apps. Anthropic's list of connectors includes Adobe, Base44, Canva, Gamma, Lovable, Miro, Replit, Vercel, and Wix. If the volunteer works in Canva, for example, the communications lead can send the design there from Claude Design.